The Invezgo connector gives Claude broker data for the Indonesia Stock Exchange (IDX). Its Claude marketplace listing names five items in this group: broker summary, for which it gives the term bandarmologi in parentheses; broker accumulation and distribution; broker inventory; broker stalker; and money-flow Sankey diagrams. One example prompt in the listing that asks about brokers is "Which brokers accumulated TLKM over the last month?"